**Q: I figured "summarize my on-call week" was enough of a prompt for Claude Cowork. Is more detail worth it?**

It is, and three additions make the difference in Claude Cowork. First, name every source: pages, customer-support escalations and production deploys. Those are the things that wake the next person up, and listing all three keeps anything from falling between systems. Second, specify the fields for each item, namely status, cause and what to watch. That triplet is what the next shift needs to triage at 2am, and the brief comes back already shaped that way. Third, say where the output goes: the on-call folder holds the record, and a post in `#oncall` ensures that the next engineer actually sees it.